**Q: My Claude Design results are hit or miss. I say "this doesn't look right" and not much improves. What should I do differently?**

Vague feedback like that is hard to act on. Something like "Tighten the spacing between form fields to 8px" tells Claude exactly what to change. A few other habits help:

- Import a complete design system, with your styles, fonts, and components.
- Name components you know exist in it, as in "Use the Primary Button component" or "Apply the Card layout pattern."
- Build in stages: core layout and content first, then interactions, edge cases, and polish.
- Say early whether the design must work on mobile, tablet, and desktop, or on just one of them.